**Handling an organization event that arrives twice**

Your handler for Anthropic's organization events may see an identical event a second time, so it needs a way to avoid acting twice. Repeats are possible with organization webhooks (beta, Claude API), and they are recognizable because the identifier does not change between copies. Keep track of the identifiers already processed and skip any that match. You can read the identifier from either of two places that always agree: the event's `id` or the `webhook-id` request header.